**When `decision` and `permissionDecision` are ignored**

A hook script in Claude Code may print `decision`, `permissionDecision`, or `continue` and see nothing change. This happens when the hook ran in the background while Claude kept working: by the time its response arrives, the action is finished and there is nothing left to stop or steer. The limitation belongs to async hooks, meaning `type: "command"` hooks with `"async": true` set.